**Q: Started a thread in the wrong Claude Code project. How do I move it?**

You can't. In Claude Code Projects (public beta), a thread, the session Claude starts for a task, is tied to exactly one project. Moving it to a different project, copying it there, and pulling it out to exist as a standalone session are all unsupported.

What does work is bringing outside work in. For a chat or a cloud session, choose **Move to project**. Some sessions show **Continue in project** in their menu in its place, and you pick that where it appears. Merging the two projects isn't a workaround, since projects can't be merged.